**Confirmations before risky clicks in Claude Code on the web**

Kofi, a freelance developer, once rolled a cloud session back to an earlier point by mistake and found no way to reverse it. Since then he has hovered nervously over anything that looks permanent, including the token buttons on his recurring jobs.

Claude Code on the web now asks first in those places. The Claude Code 2.1.334 release (December 1, 2026) added a confirmation before Rewind in a cloud session, where there is no Undo. The prompt includes a "Don't show again" option, and Kofi leaves it unselected because he wants to be asked each time.

The same release added a confirmation before regenerating or deleting a scheduled task's API token, so Kofi is asked before either action goes ahead.